Both Claude Models on Google Cloud offerings, Anthropic managed and Google managed, overlap in four areas:

- **Credentials:** each uses Google Cloud credentials, including Application Default Credentials. Access is still granted per offering, through that offering's own IAM roles.
- **Billing:** charges for each show up on your Google Cloud bill.
- **SDKs:** each uses the Anthropic SDK for your language, though with a different client.
- **Model IDs:** Claude 4.6 and later models keep their Claude API IDs on each.